Clinical data abstraction is the work of extracting, from hospital documentation, the answers that clinical registries need. Anthropic's case study on Carta Healthcare lists physician notes, lab results, medication records and surgical reports among the documents involved. It gives four example registry questions: whether a surgical patient developed an infection within 30 days, what the patient's BMI was at admission, whether antibiotics were administered within the correct window before incision, and what the door-to-balloon time was.